Roughly 30 percent is the gap to expect when identical input is counted on a model before Claude Opus 4.7, such as Claude Opus 4.6, and then on a Claude Fable or Claude Mythos model of version 5, 5.1, or 5.2. The Fable and Mythos count is the higher one, and the precise difference varies with what the prompt contains. The cause is the newer tokenizer that Claude Opus 4.7 introduced and these six models share.